Messages API code needs only two reviews once the SDK client has been swapped in a migration from Claude Models on Google Cloud (Google managed) to Claude Models on Google Cloud (Anthropic managed): model IDs and features. For models earlier than Claude 4.6, the `@` before the snapshot date becomes a hyphen:

```
claude-haiku-4-5@20251001  ->  claude-haiku-4-5-20251001
```

Each feature the code uses should be checked against the new offering's feature support. A cURL request needs more edits, namely its URL, headers, and body.